The maintainer of a login library has a coding helper built on the Claude Messages API. Its test tool is async: the app first answers with a `tool_result` whose `status` is `"running"`. For job 12, that answer drew an empty response, which the app left out of `messages`. Then the job finished, and the maintainer wondered how much of the last `user` message to rebuild.

Only the block for that call changes. A message holds one result per call, so the final result replaces the first running result and keeps the job ID:

```json
{
  "role": "user",
  "content": [
    { "type": "tool_result", "tool_use_id": "toolu_01", "content": "Job 12: 227 passed, 1 failed: test_login" }
  ]
}
```

Any other blocks in the message stay untouched. That includes an answer to a wait tool call, which records how that wait ended. Requests that send `thread` have limits to check before an earlier message is changed.